**Q: I assumed an MCP course would be all plumbing and skip the wording side. Is there anything on how to phrase the text for my tools, including when they fail?**

There is. Claude Academy's course "Build an MCP server" gives that subject its own part, titled "Write tool descriptions and error messages". The part holds two lessons. "Write descriptions for your MCP tools" deals with the text that describes each tool, and "Write error messages for your MCP tools" deals with the text for failures. In the course outline, this part comes right after the lesson on adding an MCP server to Claude Code and before the part called "Choose what to expose".